The tres-recon-gaps skill in the TRES Finance plugin for Claude Code offers two ways to resolve a reconciliation gap, which is the difference between the ledger's calculated balance and the on-chain historical balance. The first is a one-time plug, made with the `createPlug` GraphQL mutation. The second is an auto gap-fill rule, made with the `createReconciliationGapFillRule` mutation.